`ZOOM_MEETING_PASSWORD` is the environment variable for the meeting passcode in the Zoom plugin's Android Meeting SDK reference, part of Anthropic's knowledge-work-plugins repository on GitHub. Unlike `ZOOM_SDK_KEY`, `ZOOM_SDK_SECRET` and `ZOOM_ROLE`, which are marked as required, it is listed as "Conditional". Its value can be read from the Zoom invite details or obtained through the Meetings API.